An infrastructure engineer uses Claude Code through Bedrock, which his company hosts in a separate AWS account. He configured `awsCredentialExport` to supply the cross-account credentials, yet authentication fails on machines that already have everyday AWS credentials in place. His workaround has been to clear those credentials before every launch.

The symptom matches behavior that Claude Code 2.1.141 (May 13, 2026) changed. Before that release, `awsCredentialExport` was skipped when ambient AWS credentials resolved, meaning credentials already available in the environment. From 2.1.141, on Bedrock, `awsCredentialExport` always ran when configured, which fixed auth for cross-account access. He should run `claude --version`, update if it reports something older than 2.1.141, and keep `awsCredentialExport` configured. The step of clearing ambient credentials can then go.